**System prompt instruction for ending batches with `screenshot`**

The `system` parameter is where you ask Claude to close every batch action with a screenshot. In the Claude API computer use toolset, a batch action means several `tool_use` calls issued in one turn. A Python SDK request with the instruction looks like this:

```python
response = client.messages.create(
    model="claude-opus-5-5",
    max_tokens=4096,
    system="End each group of actions with a screenshot so you can verify the result before continuing.",
    messages=messages,
    tools=[{"type": "computer_toolset_20260801"}],
)
```

Claude typically finishes a batch this way already, and the instruction asks for it on every batch.